**`mcp_server_name_invalid` (HTTP 400)**

`mcp_server_name_invalid` is an error code of the beta Claude Messages API, returned with HTTP status 400 in `error.details.error_code`. It means that the model does not accept the name of an MCP (Model Context Protocol) server that the request names, whether in `mcp_servers` or in an `mcp_tool_use` block. Rename the server everywhere the request names it, then retry.